A graduate student in pharmacology has to brief her advisor on existing trials and FDA guidance for a compound, and she has no need for a drafted protocol yet. The Research Only workflow of the clinical-trial-protocol skill in Anthropic's anthropics/healthcare GitHub repository fits that scope, because it executes only two steps. Step 0 follows `references/00-initialize-intervention.md` and collects information about the intervention, meaning the device or drug. Step 1 follows `references/01-research-protocols.md` and covers clinical research and FDA guidance. The workflow then generates a formatted research summary. It begins by checking for `waypoints/intervention_metadata.json`; with no metadata it starts from Step 0. Any step that the metadata already marks as complete is skipped with the message "✓ Step [X] already complete".